`finance-analyst` is described as a finance analyst for Windsor.ai and ships with the Windsor.ai for Finance plugin for Claude. It is meant for multi-step work across Stripe, QuickBooks, PayPal, Xero, Chargebee and Braintree. Examples given in its description include reconciling payouts with accounting and explaining a change in revenue.